Dele's events company already has basic video working in its Windows client. The next release should add streaming, phone guests, captions, a whiteboard and smaller side rooms, and he wants to know whether the entry points exist before he plans the sprint.

They do. Beyond audio and video, `IZoomVideoSDK`, the main interface of the Zoom Video SDK for Windows, offers these accessors according to the Zoom plugin's Windows API reference: `getLiveStreamHelper()`, `getIncomingLiveStreamHelper()`, `getPhoneHelper()`, `getLiveTranscriptionHelper()`, `getCRCHelper()`, `getWhiteboardHelper()` and `getSubSessionHelper()`.

One more accessor has a return type whose name is abbreviated and so does not mirror the method name:

```cpp
virtual IZoomVideoSDKRTMSHelper* getRealTimeMediaStreamsHelper() = 0;
```

If Dele declares a variable for real-time media streams, its type is `IZoomVideoSDKRTMSHelper*`, while the call itself spells out `getRealTimeMediaStreamsHelper()`.